Dmitri, who builds internal tooling at a logistics company, listed another plugin by name in his Claude Code plugin's manifest. Now he wants to say which releases are acceptable, and a plain name leaves no room for that.

He should switch that entry in the `dependencies` array of `.claude-plugin/plugin.json` to an object whose fields are all strings. The required `name` is the dependency's plugin name as it appears in its marketplace entry. The `version` field holds a semantic-version range. The `marketplace` field names a different marketplace to resolve `name` in, and an allowlist controls such cross-marketplace dependencies.

```json
{ "name": "db-migrate", "version": "^3.0" }
```

This entry sets no `marketplace`, so Claude Code looks up `db-migrate` in the same marketplace as Dmitri's own plugin.